**The shared drive Claude can't see**

A civil engineer starts a task from **New** with his bridge-survey Cowork project selected. Claude reads his local drawings but reports that the department's network folder is missing.

Where an organization deploys Claude Desktop with its own model provider, such a task on the computer can use the project's files and its folders on that computer, except a folder that:

- is on a network drive (on a Mac, on any other disk);
- is reached through a symbolic link;
- came with an import or was added in an older version of Claude Desktop, until it is added again;
- doesn't answer in a second or two.

The app tells Claude which folders are missing, unless the first message is a command such as `/compact`. To use the missing folder, he adds it to the task or starts the task from the project's page.